**"Reclaim your time" instead of "optimize"**

"Reclaim your time" and "focus on what only you can do" are the phrases Jamf prefers when it talks to employees about using Claude. Words such as "efficiency" and "optimize" are left out on purpose because, in the view of Senior Director of Information Technology Melissa Dunham, they feel corporate and cold. These language choices belong to Jamf's internal AI adoption campaign, named "Work on What Matters."